**Q: For Claude Models on Google Cloud (Anthropic managed), is the Python install a separate Google package like the npm one seems to be?**

The two languages package it differently. In Python, the client comes with the `anthropic` package when you add the `google_cloud` extra, written with an underscore:

```bash
pip install -U "anthropic[google_cloud]"
```

TypeScript has a dedicated npm package, written with hyphens:

```bash
npm install @anthropic-ai/google-cloud-sdk
```

Either command installs the SDK client for Claude Models on Google Cloud (Anthropic managed), `AnthropicGoogleCloud`, which is in beta. Once it's installed, set `ANTHROPIC_GOOGLE_CLOUD_PROJECT` and `ANTHROPIC_GOOGLE_CLOUD_WORKSPACE_ID` so that the client picks up your Google Cloud project and your workspace.